**Grounding a new trial protocol in precedent studies using Claude**

A protocol writer drafting a new clinical trial often wants the design to reflect industry standards and what comparable studies have already done. Claude can support that work by querying ClinicalTrials.gov, the trial registry managed by the National Library of Medicine at the NIH, for earlier studies and their outcome measures and eligibility criteria. An individual user enables this under Settings > Connectors by finding "ClinicalTrials.gov" and clicking "Connect". This way of using Claude's ClinicalTrials.gov connector is called Systematic Protocol Design & Endpoint Benchmarking.